Noor is a freelance translator who has just moved abroad. Asked to confirm that she is 18 or over for Claude, she would prefer to show an official document, and she has both a passport and a national ID card in her desk drawer.

The method that fits is ID verification. Noor takes a photo of her ID and uploads it from her device. A passport, a driving license or a national ID card are examples of the kinds of document used. Which IDs are accepted varies by country and by provider, so she shouldn't assume that both of hers will work. If her check is with Yoti, she can consult Yoti's full list of supported documents at developers.yoti.com/identity-verification/supported-documents. The verification methods on offer may also vary.